**Q: If I turn on local recording in the Zoom Meeting SDK for Windows, that gives me the raw video frames to process, doesn't it?**

No, frame access is a different feature. The Meeting SDK Windows guide in the Zoom plugin for Claude (anthropics/knowledge-work-plugins) separates three kinds of recording:

- **Local recording** writes the meeting's video and audio to the local disk as MP4 files, through `IMeetingRecordingController`.
- **Cloud recording** is saved to Zoom's cloud storage.
- **Raw recording** gives direct access to raw frames.

What you are describing is raw recording, which the plugin covers in a separate example, `raw-video-capture.md`. Local recording is the one to pick when the result you want is an MP4 file on the machine.